Priya, a backend developer, tries to open a second Claude Code session on its own copy of a large repository with `claude --worktree fix-billing`. The command fails, and the error includes `This repository is a partial clone`.

A git worktree is a separate working directory on its own branch, and Claude Code builds it from a starting commit. This error means Claude Code was unable to fetch all the git objects that commit requires.

The message itself holds the remedy. Priya finds the sentence that ends in `try again` and carries out the step it describes. She then retries from the same shell in which she took that step, either by running `claude --worktree` again or by starting `claude` there and repeating her request for a worktree.